**Which endpoint creates a Zoom meeting, and what goes in the body?**

According to the rest-api skill of the Zoom plugin for Claude (in the anthropics/knowledge-work-plugins repository), you send `POST https://api.zoom.us/v2/users/me/meetings` with a JSON body. The body holds fields such as `topic` and `type`, plus a nested `settings` object for options like `join_before_host` and `waiting_room`. The plugin's Node.js usage example passes the object below as that body, where `type: 2` means a scheduled meeting:

```javascript
const meetingData = {
  topic: 'Team Standup',
  type: 2,  // Scheduled
  start_time: '2025-03-15T14:00:00Z',
  duration: 30,
  settings: {
    join_before_host: false,
    waiting_room: true
  }
};
```